Maya is building a meal-planning app whose customers connect their own Claude organization through Claude Platform OAuth, a Beta Service whose behavior can change. Her callback handler, the route at the app's redirect URI, looks only for an authorization code, so a failed approval crashes it.

The failure details are already in the URL. `auth.claude.com` reports authorization errors as four query parameters on the redirect URI: `error`, `error_description`, `state`, and `iss`. Maya's handler should check for `error` before looking for `code`, then branch on its value.

The values are standard OAuth 2.0 errors from RFC 6749, with one exception, `user_profile_already_linked`, which needs its own branch in her handler. These redirects happen only when the `redirect_uri` matches a URI registered on the app. For any other `redirect_uri`, `auth.claude.com` doesn't redirect the browser.